**Q: We prototyped a commerce agent from anthropics/commerce-agents on the Agent SDK and now want to try the hosted version. Where do the model and effort settings go in each, and which values should we pick?**

The two paths carry them differently. In Anthropic's anthropics/commerce-agents, the Agent SDK runtimes copy `config.model` and `thinking_effort` into the options. The hosted manifests set `model.id` and `model.effort` instead.

| Path | Model | Effort |
|---|---|---|
| Agent SDK runtimes | `config.model` | `thinking_effort` |
| Hosted manifests | `model.id` | `model.effort` |

On the choice itself, the commerce-architecture skill of the commerce-builder plugin says: "Choose the values with your own evals." The plugin's `/author-commerce-evals` command builds an eval suite with a runner, the first ten cases against your own catalog, and a replay gate for CI.